**Unrecoverable losses on day one of Terraform management**

An administrator writes a minimal Terraform resource for a Slack workspace that has long been set up in Claude Tag, then applies it. Stored settings missing from the block are cleared for good, and Claude may end up on or off as a result. The same risk holds for a channel that is already set up. To prevent it, import the channel or workspace, or copy each setting worth keeping into `settings`. Claude Tag controls Claude in Slack, and its API is a Claude Enterprise-only beta.